The Revealed connector for Claude comes with one stated prerequisite: the user needs a Revealed account. Revealed is an account intelligence layer for commercial teams selling into healthcare and life sciences. As its Claude marketplace listing explains, the access that the connector provides is scoped to the user's own Revealed workspace and account book.